**Rules to preserve when editing the Daily brief agent**

An agent running on a schedule should neither go searching for tokens nor record workarounds in `notes.md`, according to the Daily brief quickstart in anthropics/claude-quickstarts. Its CLAUDE.md asks that both prohibitions survive any rewrite of the agent's instructions. The place where they are stated is the set of run steps in `agent.md`, which each scheduled Claude Managed Agents session follows.